**Q: I figured a retry on one of Claude Fable 5.2's permitted fallback models would keep its reasoning, since the pairing is officially allowed. True?**

Being a permitted fallback target doesn't preserve the reasoning. When a turn runs on another model, the API drops the thinking blocks that Claude Fable 5.2 or Claude Mythos 5.2 produced, and retries on Claude Fable 5.2's permitted fallback targets are included in that rule.

Outside the pair, the one exception is Claude Opus 5.6: turns that run on it keep the reasoning from Claude Fable 5.2 and Claude Mythos 5.2. A switch between Claude Fable 5.2 and Claude Mythos 5.2 keeps the reasoning as well.